**Why does tabular-review make me pick a type for each column? Why not let Claude just write an answer?**

Consistency is the reason. According to the `tabular-review` skill in the `corporate-legal` plugin (Anthropic's `anthropics/claude-for-legal` repository), what makes a tabular review useful is "that Column C means the same thing in row 1 as in row 200." Its reasoning is short: "Free text drifts. Types hold." Every column therefore gets a type, which constrains the format that the answer can take. Seven types are available: `verbatim`, `classify`, `date`, `duration`, `currency`, `number` and `free`. Free text does remain an option through the `free` type, but the skill says to use it sparingly.